Whether a term in a Datadog log search needs an `@` depends on what it names. The reserved fields `service`, `status`, `host` and `source` are written bare, as in `service:web` or `status:error`. Log attributes take the prefix, as in `@http.status_code:>=500`. The datadog-api skill in Anthropic's claude-tag-plugins repository shows both kinds together in its log query syntax example, `service:web status:error @http.status_code:>=500 "exact phrase" -excluded`.